**What Claude Code checkpointing tracks and how many checkpoints it keeps**

Checkpointing in Claude Code follows the changes made by Claude's file editing tools. A checkpoint, meaning a restore point for the files Claude edits, is created by every prompt you send that starts a turn. Retention within a session has a limit: Claude Code holds file snapshots for the 100 most recent checkpoints. The checkpoints are used through the rewind menu, which `/rewind` opens.